The Make plugin's listing in the Claude marketplace says that users can build, run and manage Make automations and AI Agents from three places: Claude Chat, Cowork or Claude Code. It adds that the automations and agents are connected to the apps and data they need, and that the user does this work without switching tools.